After a few bad refund answers long ago, a developer at a meal-kit company added two lines to the support agent's instructions: one telling it to verify twice, the other to be maximally thorough. The agent now runs on Claude Opus 5, and each ticket costs more than the budget allows.

Those two lines are the first candidates in a prompt audit, which is a review of the system prompt against the model currently running it. Anthropic's support-desk evaluation, with 44 tickets, tested such patterns one at a time. On Claude Opus 5, removing "verify twice" cut the cost per ticket by a third. Removing "be maximally thorough" cut it almost as much.

The developer can delete each line separately, rerun a sample of refund tickets on Claude Opus 5, and record cost and correctness after each deletion.